Three Claude models share the work inside a sports-news site: Claude Haiku 5.5 tags match reports, Claude Sonnet 5.5 writes recaps, and Claude Opus 5.6 drafts long features. Ingrid keeps a spreadsheet with a "still supported?" column and assumes she needs a separate page per family to fill it in.

One page is enough. The Model deprecations page on Claude Platform reports lifecycle status for every Claude model, so the Haiku, Sonnet and Opus rows of her spreadsheet can all be checked at https://platform.claude.com/docs/en/about-claude/model-deprecations. It carries each model's retirement commitments too.

Lifecycle status describes where a model stands between release and retirement. Claude Sonnet 5.5, for example, is Active (legacy): it remains available, while Claude Sonnet 5.6 is the current Sonnet model. Ingrid replaces her three planned bookmarks with this single address.